**We serve customers with Claude, and our old EFS bucket is Draining. Can we close it out ourselves?**

That depends on your platform and on Anthropic's records. For Enterprise Frontier Safeguards (EFS, in beta), **Draining** means that no workspace uses the bucket now but one did. Deleting the storage destination ends Anthropic's use of such an Amazon S3 bucket, and the delete can't be undone. On Claude Platform, you can delete it only if Anthropic's records show that your organization uses Claude for internal tools alone, which doesn't match what you describe. On Claude Platform on AWS, a destination can't be deleted once a workspace has used it. If you can't delete yours, talk to your Anthropic account team before you remove Anthropic's access.